# Troubleshooting headcount reconciliation in Claude Cowork

**Claude cannot see the roster, plan, or payroll files.**
Check that the Workday export, the headcount plan, and the payroll register are together in one folder, and that you gave Claude access to it in the Claude desktop app. Claude writes the reconciliation back to this working folder, so look there for the output.

**Records are not matched the way you expected.**
See whether the prompt says how to match them. Naming the HRIS (human resources information system), the plan, and the general ledger (GL), together with the phrase "by cost center and employee ID", gives Claude the exact join for the three tables.

**The HRIS and the GL use different cost-center codes.**
Add your cost-center crosswalk, a file that maps one system's codes to the other's, to the working folder. A file such as `cost-center-map.csv` handles these cases.

**A scheduled run did not reach a folder on your computer.**
Claude can use a local folder during a scheduled task only if the computer stays on and awake with the Claude desktop app open.

**You want the reconciliation to recur and it doesn't yet.**
Open Scheduled in the sidebar, or ask Claude to create a scheduled task. If you have saved the workflow as a skill named `/headcount-recon`, this request works:

```text
Set up a scheduled task for every Monday at 9am: if a new Workday export is in FY26-Close/Headcount, run /headcount-recon on that export, the FY26 plan, and the payroll register, and write the by-cost-center recon there.
```

When `FY26-Close/Headcount` is on your computer, the on-and-awake requirement applies to every Monday run.